Claude Enterprise, the Anthropic offering that gives employees access to Chat, Claude Cowork, Claude Code, and company connectors, comes with two network controls. One is IP allowlisting. The other is network-level access control, which prevents access to personal or non-corporate Claude instances from enterprise networks. Anthropic names both among the features meant for organizations with compliance obligations.